Amara, a network engineer, writes hostnames the way she does in DNS work, sometimes with capitals and sometimes with a final dot. While drafting the list of addresses that Claude Code's HTTP hooks may target, she starts adding a separate entry for each spelling of the same server.

Those duplicates aren't needed in `allowedHttpHookUrls`, the setting that limits HTTP hook URLs to an array of patterns with `*` as a wildcard. Hostname matching there is case-insensitive. It also treats `hooks.example.com.`, where the trailing dot marks a fully qualified domain name, as the same host as `hooks.example.com`, which is how DNS treats the two.

```json
{
  "allowedHttpHookUrls": ["https://hooks.example.com/*"]
}
```

With this single pattern, a hook whose URL spells the host `Hooks.Example.com` or `hooks.example.com.` matches just as the plain lowercase form does.